**Incident walkthrough: four Claude API delivery errors in one afternoon**

Tomás maintains an OpenTelemetry Collector that receives spans from the Claude API through a destination, the Console entry that holds the collector's OTLP endpoint and credentials.

At 13:10 his dashboards thin out. In the Claude Console, the destination's **Delivery** column reads **Failing**, and hovering over the word shows the last error: an HTTP error with status 429. Statuses 408, 429, and 5xx share a likely explanation, which is an endpoint that is overloaded, is limiting request rates, or has hit an error. Another 4xx status, apart from 401, 403, and 404, would have suggested that the endpoint refused the request, for example over its size or format.

He restarts the collector. The error becomes "Connection failure", meaning the API couldn't connect at all. Once the collector is up but slow, the error is "Timeout": the endpoint didn't respond in time. Response headers are due within 5 seconds, and a whole delivery times out after 10 seconds. He never sees "TLS failure", which would have sent him to look at TLS problems such as the certificate.

A colleague then adds a proxy rule that redirects the old URL to a larger cluster. The column changes to **Disabled**, and hovering over that word gives the reason. The API doesn't follow redirects, and a 3xx response disables the destination. Tomás enters the URL that the proxy was redirecting to, saves it, verifies it with **Send test**, and clicks **Enable**. The spans dropped while the destination was disabled are not sent afterward.